**Do I have to hand-edit settings to manage hooks in VS Code?**

*As far as I know, the Claude Code extension has no UI for hooks, so I've been editing the settings by hand. Still true?*

Not since Claude Code 2.1.269, released on September 11, 2026. That version added a Hooks dialog to the VS Code extension's command menu. In it you can view your hooks, and you can add, edit or remove hooks in three places: user settings, project settings and local settings.

Three kinds of hook stay read-only in the dialog: managed hooks, plugin hooks and session hooks. If a hook won't let you edit it there, check whether it belongs to one of those groups.